Suppose a support tool built on Claude is given a product manual and then states a specification that the manual contradicts, or asserts something that is simply false. Either failure weakens the reliability of the tool. Both kinds of output, the factually incorrect and the inconsistent with the provided context, go by one name: hallucination. Even the most advanced language models can occasionally produce it.